**Can my script inspect the vaulted key before using it?**

*In a Claude Managed Agents cloud sandbox, I'd like a bash script to check the format of `NOTION_API_KEY` and then call the API with it.*

The check won't see the key. For an `environment_variable` vault credential, code in the sandbox reads an opaque placeholder, not the secret, so a format check would be examining the placeholder.

The API call itself can still work. Anthropic substitutes the real value at egress, after the request leaves the sandbox, under two conditions. The placeholder must be in the request headers or body, since the URL path is never substituted, and the request must target one of the credential's allowed hosts, such as `api.notion.com`. Have the script send the value verbatim and skip the local inspection.